On a platform that grades student programming assignments, Claude runs submissions from the shell. The developer added a timer that simply stops waiting after a while. A submission with an infinite loop kept running in the background, and every later command stalled behind it.

Giving up on the wait is only part of the job. With Claude's bash tool (`bash_20250124`), the application owns the shell process and the timeout, so it also owns the cleanup. When a command passes its deadline, do three things:

1. Stop the shell and everything the command started, which ends the hung program and its children.
2. Restart the bash session, so the next command has a working shell.
3. Return the timeout message to Claude as an error `tool_result`, the block that answers Claude's command request.

That result carries text such as `Error: command did not finish within 30 seconds` and sets `is_error` to `true`, marking the tool call as failed.